**Unpaid Airwallex invoices that nobody owes**

Invoices that no customer owes can end up in a list of unpaid Airwallex invoices. The cause is that voiding an invoice leaves it reporting `payment_status: UNPAID`, so a filter on that field by itself lets voided invoices through. There are two ways to exclude them: add `status: FINALIZED` to the filter, or remove every row where `status` is `VOIDED`. The warning and both remedies appear in invoice-chase, a skill in Anthropic's small-business plugin.